The workstations in Kenji's research lab sit behind a firewall with a very short allowlist, and he wants to add just one destination: the lab's inference provider. A trial of Claude Desktop on third-party (3P) with the standard installer also needed `downloads.claude.ai`, which supplies the VM workspace bundle and Claude CLI binary at session start.

The offline installer variant removes that requirement. With it, `downloads.claude.ai` is not needed, and the inference provider is the only required egress.

Three conditions go with this result. Kenji must turn off all six connections to Anthropic: crash reporting, product analytics, non-essential services, auto-updates, the model catalog, and the Web Fetch domain check. The devices must not use the Enterprise Admin Console. They must also leave optional features off, such as SSH remote sessions or the built-in browser, since those add connections to Anthropic.